**Which copy to cut the close-up from**

A developer processing photos of product labels shrinks each photo before sending it to Claude, discards the large file, and cuts close-ups from the small copy. The fine print is no easier to read.

The zoom-tool pattern in the Claude Cookbook corrects two things here. The crop should come from the full-resolution original, not from the downscaled copy. It should then be scaled up to the model's image budget, so that small elements get enough visual tokens to be read.

The recipe's Python code therefore keeps both versions: `originals` to crop from, and `views`, the pre-resized copies whose size defines the coordinate space. Its `handle_zoom()` helper does the cropping and enlarging:

```python
return handle_zoom(originals[image_index], views[image_index].size, x1, y1, x2, y2)
```

In the recipe's test, a 1325x233px region of the original was returned magnified to 2576x453px.